Model-specific data retention requirements are the rules to check before using Claude Opus 5.6 in two situations: when an organization uses zero data retention, and when it reaches Claude through a cloud platform. For this model the requirement is 30-day data retention, with an exception for organizations that are eligible to use it with zero data retention. The Claude API rejects a request that falls short of the requirement with a 400 error.